Choosing between the agent toolset and an MCP server's toolset is unnecessary in Claude Managed Agents, because a single agent can list both. A PHP developer building a "GitHub Assistant" on `claude-opus-5-6` puts a `BetaManagedAgentsAgentToolset20260401Params::with(...)` object and a `BetaManagedAgentsMCPToolsetParams::with(...)` object side by side in `tools`, and declares the server itself in `mcpServers`. All of it is handed to `$client->beta->agents->create()`, the beta Claude PHP SDK method, which should run once and stay out of the request path.

```php
// $mcpServer, $agentToolset and $mcpToolset are built earlier with ::with()
$agent = $client->beta->agents->create(
    name: 'GitHub Assistant',
    model: 'claude-opus-5-6',
    mcpServers: [$mcpServer],
    tools: [$agentToolset, $mcpToolset],
);
```